**Connect over SSH instead (Claude Science, Claude desktop app)**

**Connect over SSH instead** is the option for attaching a machine to Claude Science over SSH, and it needs Claude desktop app version 18.57950 or later. Open **Science** in the sidebar, select **Add compute** under **Remote compute**, and select **Connect over SSH instead** if it appears. Pick your machine, or add it with **Add SSH connection**. Select **Connect** (or **Start new chat**, then send the message), and select **Allow** when Claude asks. The machine is then available in your other chats in the app too. Over SSH, Claude's shell commands run as you, without a sandbox.